The backend of a vinyl record appraisal app maps Claude's replies onto its own classes. The class for reasoning has two fields, a type and a text, and the app rebuilds the conversation from these objects on each turn. The second turn fails with a 400 `invalid_request_error` from the Claude API:

```text
messages.{i}.content.{j}.thinking.signature: Field required
```

Thinking blocks, the content blocks that carry Claude's reasoning, come with a signature. The app's class has no field for it, so the block was rebuilt without one.

Send back the block that came in the response. In practice, the app keeps the original block alongside its own objects and uses the original when it assembles `messages`. A thinking block can't be written by hand, so filling the gap with a placeholder won't work: a changed or empty signature fails as invalid.